Secrets end up in the Terraform state produced by the Claude Gateway Cloud Run example (`examples/gateway/gcp/terraform/` in anthropics/claude-code), so that state must never be committed. For shared use, the example's prerequisites call for a remote backend, meaning Terraform stores its state somewhere other than the working directory. Teams are advised to add one so that state is shared and locked; the sample is a `gcs` backend with the prefix `claude-gateway/cloudrun`.